**How Claude Desktop reads the `remoteFileDownloads` value**

`remoteFileDownloads` accepts `limited`, `all`, or `none` in Claude Desktop 5.1231.0 or later, and letter case is ignored, so `Limited` works like `limited`. A mistyped value is treated as `none`, which means users can download no files from an SSH host or a WSL Code session. Windows adds a second effect. If the mistyped value is in a machine policy (`HKLM`), Claude Desktop also refuses WSL sessions, even where machine policy sets `disableWslSessions` to `false`.